**What kind of bug makes an eval report a breakthrough that never happened? A small edit to our Claude API prompt supposedly transformed the score, and the outputs read the same to me.**

Look at the aggregation arithmetic. Two mixups are known to produce phantom breakthroughs. One is confusing a mean with a sum. The other is confusing a per-rep figure with a per-case figure, where a rep is one repeated run of the same case. Either can make two numbers look far apart when the grades underneath are not. To check, set aside the aggregate field in your results and recompute the headline for both prompt versions from the per-case `grade` values in the raw rows.